# A conversation about where refusal fallback middleware runs

**New engineer:** We want refused Claude requests retried on another model from our own code. Can every project here use the SDK middleware for that?

**Lead:** Most can. It ships in Python, TypeScript, C#, Go, Java, PHP and Ruby. Our Rust tool can't use it, and neither can scripts built on the `ant` CLI, because those two don't have it.

**New engineer:** Half our traffic goes through cloud providers.

**Lead:** It's available on the Claude API, Amazon Bedrock, Amazon Bedrock (bedrock-runtime), Claude Platform on AWS, Microsoft Foundry, and Claude Models on Google Cloud, both Anthropic managed and Google managed. The status is beta on every one of them.

**New engineer:** Then the PHP app on Foundry is fine?

**Lead:** That one is an exception. The middleware handles Create a Message calls made through the SDK's beta namespace, streaming or not, and lets any other call pass untouched. The PHP client for Microsoft Foundry has no beta namespace, and the PHP client for Amazon Bedrock (`bedrock-mantle`) has none either. With those clients we write the retry ourselves.

**New engineer:** Which models does the feature support?

**Lead:** Twelve. The Opus models are `claude-opus-5`, `claude-opus-5-5` and `claude-opus-5-6`. Sonnet has `claude-sonnet-5-5` and `claude-sonnet-5-6`, and Haiku has `claude-haiku-5-5`. Fable covers `claude-fable-5`, `claude-fable-5-1` and `claude-fable-5-2`, and Mythos covers `claude-mythos-5`, `claude-mythos-5-1` and `claude-mythos-5-2`.

**New engineer:** So I check the language, then the platform, then the model.

**Lead:** And then open the code and confirm that the call really uses the beta namespace.